Go through every workspace before the first request leaves a staff-use organization that you created in Anthropic's Verification Portal. This check is for companies that serve Claude to customers and are adding the Enterprise Frontier Safeguards (EFS) beta for their own employees. The thing to look for, if your company uses it, is the US-only inference setting, and each workspace in that internal organization should have it.